**What exactly does Claude Tag's read-only mode govern? I'm writing the onboarding note for our IT team and don't want to overstate it.**

It governs manual changes, meaning the ones people make in claude.ai and in Slack while the mode is on. Each kind of change is either refused or allowed, and the rules fall into four areas: Claude Tag settings, channels, Slack workspaces and Enterprise Grids, and Bundles (which give Claude access through contents such as repositories and credentials).

Avoid calling it a full freeze, because several changes remain allowed. Also note that rank doesn't bypass it: a refused change is refused for an organization owner too. The mode belongs to the Claude Tag API, which is in beta and available to Claude Enterprise organizations only.